**Decision Guide: A Read Returns `NOT CONNECTED` During an Estate & Tax Brief**

The `estate-and-tax-brief` skill in Anthropic's Claude for Financial Advisors plugin pulls a household's data from connected systems. Its Connector Placeholder Convention governs what Claude does when one of those reads comes back `NOT CONNECTED`.

**If the CRM read failed and the advisor has already supplied a summary or notes,** Claude builds the Since We Last Met recap from that material and writes the brief.

**If the CRM read failed and nothing was supplied,** Claude inserts the sentence "This is where I'd pull [household]'s last meeting notes and action items from [system], but it isn't connected in this session," adds a "— pending [system]" marker, carries on to Steps 2–4 and writes the brief. The offer to connect the CRM, or the request for a manual summary of the last meeting, comes only after the file is written. The skill's reasoning is that "a brief with one pending section is the deliverable, while a question with no brief behind it is a stall," and that in a single exchange the advisor may never see a file at all.

**If the estate-plan read failed,** Claude says Wealth.com isn't connected and offers two routes: connecting it, or having the advisor paste or upload a trust/estate summary such as a trust schedule of assets, an attorney letter or their own notes. Claude does not wait, and it marks that part "— pending estate documents." Guessing is excluded because the plan's intent must come from the plan as reported, never from what a plan of that kind usually says.

**If the tax look-back read failed,** the fallback is connecting the platform or supplying a prior-year return or tax summary. The marker is "— pending tax documents," and nothing is estimated.

In both Wealth.com cases, Claude folds in whatever the advisor provides afterwards.